The nightly reporting job at a furniture retailer has been switched off for good. Viktor, the developer who maintained it, wants to look at the account it had in the company's Anthropic organization and then retire that account from code.

Three methods in the Anthropic TypeScript SDK work on one service account, and each returns a `ServiceAccount`. `client.organization.serviceAccounts.retrieve(serviceAccountID)` reads it with GET /v1/organizations/service_accounts/{service_account_id}. `update(serviceAccountID, { ...params })` changes it through a POST to the same path. `archive(serviceAccountID)` sends POST /v1/organizations/service_accounts/{service_account_id}/archive. Service accounts have no delete method in this SDK, so Viktor's retirement step uses `archive`.

```ts
const accounts = client.organization.serviceAccounts;

const before = await accounts.retrieve(serviceAccountID);
const archived = await accounts.archive(serviceAccountID);

// To change an account instead:
const updated = await accounts.update(serviceAccountID, { ...params });
```